**We've chosen a file store backend for the Files API on self-hosted Claude Managed Agents. What else has to be filled in so the server knows where files go? We're leaning toward S3.**

Every value of `files.store.backend` has its own location keys:

| Backend | Settings |
| --- | --- |
| `azure` | `files.store.azure.account` (storage account), `files.store.azure.container` |
| `gcs` | `files.store.gcs.bucket` |
| `s3` | `files.store.s3.bucket`, `files.store.s3.region` |
| `directory` | `files.store.directory.path` |

For S3, give the bucket name and check the Region. `files.store.s3.region` (`CMA_FILES__STORE__S3__REGION`) takes the value of `AWS_REGION` by default, and you must set it when `AWS_REGION` isn't set. The `s3` backend, like `azure` and `gcs`, also needs `store.backend: postgres`. If you choose `directory` instead, the path must point to a directory that already exists.